`httpx2.alias_httpx()`, used by applications on `anthropic` Python SDK 1.x to make `httpx` and `httpcore` resolve to `httpx2` and `httpcore2`, has a strict ordering rule. It has to execute before any code in the process imports `httpx` or `httpcore`, and it raises `RuntimeError` when that order is broken. Repeating the call is harmless, since a second invocation is a no-op.

```python
import httpx2

httpx2.alias_httpx()
httpx2.alias_httpx()  # no-op
```